A data team runs a Claude tool that turns plain-English questions into SQL. Its fourth test run shows a diff of the edited files in the report, but nothing showing how far the prompt has moved from the original version. The engineer assumed one patch file would cover both.

The claude-api skill's eval report builds these two views from different files in a non-baseline variant directory such as `v4/`.

The diff view in the Harness Changes panel comes from `change.patch`, a unified diff of the harness files that were edited, cut against the user's real source paths. The cumulative vs-baseline diff comes from snapshot pairs: `<name>.before.<ext>` plus `<name>.<ext>` for each edited file.

This team supplied the patch alone, so it needs to add the snapshot pairs. A missing file of either kind raises no error; the matching view is absent.